Moving a declined Claude API request to another model means writing its prompt to that model's cache, because the cache there starts cold for the retry. Developers who build their own refusal retry can sometimes escape this expense. The condition is that the model returns a token. Where it does, the mechanism that avoids the cache-write cost is redeeming fallback credit.